**We ask Claude Opus 5.6 for a bare number at `low` effort, and now and then it's wrong. Can we improve that without a big jump in tokens?**

Yes. At the `low` and `medium` effort levels, a number-only request occasionally leads Claude Opus 5.6 to skip steps and miscalculate. If your application depends on those answers, put this in the system prompt:

```text
Before you give a number, work the calculation out step by step, in your thinking or with a tool, even when the user asks for the number only.
```

The instruction directs the working into the model's thinking or a tool, so the user's request for only a number still stands. Anthropic's testing showed a significant drop in errors, and output tokens rose by a very small amount.